**Our design rule bans re-checking answers. A colleague says that bans advisors as well. True?**

*This is for a helpdesk agent on Claude Managed Agents that resolves one ticket at a time.*

Your colleague is stretching the rule. For one-question-at-a-time agents in Claude Managed Agents (beta), the advice is against extra passes over the same answer: subagents that re-solve, check, vote or audit, and client-side loops, sessions or model calls that do likewise. These multiply the cost of every answer. An advisor, which the agent consults mid-turn while it works on its reply, falls outside that advice. It is a separate choice and isn't counted as an extra pass, so your team can decide on it independently.